Nadia, an operations engineer at a publishing house on Claude Enterprise, just wants the newest files of the editorial team's plugin. She typed the plugin's display name into one part of the URL and the word `latest` into the other, and got no archive back.

The Download Plugin Version Archive endpoint of Anthropic's Plugins API works from IDs. Its path, `/v1/organizations/plugins/{plugin_id}/versions/{version}/content`, has two parameters. `plugin_id` is the ID of the Plugin and carries the prefix `plugin_`. `version` is the ID of the Plugin Version and carries the prefix `pluginver_`. The value `latest` is not accepted for `version` here.

Nadia has to supply the specific `pluginver_` ID of the version she wants, even when that is the most recent one. The Plugins API is closed to Claude Console organizations and those with HIPAA readiness enabled.